**Q: I came across a file called component-patterns.md while browsing Anthropic's GitHub. What is it, and where does it belong?**

It is a reference document inside the plugin-structure skill, which is part of the plugin-dev plugin in Anthropic's `claude-plugins-official` repository. The full path is `plugins/plugin-dev/skills/plugin-structure/references/component-patterns.md`.

The file describes advanced patterns for organizing the components of a Claude Code plugin, such as commands, agents, skills and hooks. It opens with the component lifecycle, meaning how Claude Code discovers components and later activates them, and then sets out layouts for each component type with notes on when to use each one. The skill's README lists it alongside a second reference, `manifest-reference.md`, which documents the fields of `plugin.json`.